Priya staffs the help desk at an engineering consultancy. After her administrator loosened the account restriction in Claude Desktop, some engineers saw the newly permitted organization without restarting. Others reported that nothing happened until they had quit and reopened the app two times.

The Claude Desktop version explains the difference. The administrator's change was to the **Allowed organizations** list in the Enterprise Admin Console, and the same rule covers the **Block other accounts after a member signs in** switch. A device gets such a change when a user next uses the app signed in to the organization. When the change allows more accounts, Claude Desktop applies it without a restart. Before version 6.28899.2, standard Claude Desktop applies the change at its next start, and a user might need to quit and open the app twice. Priya can tell engineers on earlier versions to expect that second relaunch.